A week into his job as a demand generation specialist, Kofi wants to ask about webinar leads in his team's Slack channel. He doesn't know whether Claude can reach the CRM from there, so he has been messaging colleagues to find out.

Claude Tag, where people tag `@Claude` in Slack, can tell him directly. A connection links a channel to an outside tool, such as HubSpot, Notion or Snowflake. To see what the channel has, Kofi posts this message in it:

```text
@Claude what can you access from this channel?
```

Lead questions use a go-to-market connection like HubSpot or Salesforce, so that is what he looks for in the reply. If the channel is missing it, an admin can add the connection. The same check is useful before asking policy questions, which use a knowledge and docs connection, or scheduling a metrics digest, which needs a data warehouse connection.